**Q: I'm new to this and I only use Claude.ai. My understanding is that skill-creator follows the same basic process there, just with some parts adjusted. Have I got that right?**

Yes. According to the skill-creator skill in the anthropics/claude-plugins-official repository, the core workflow on Claude.ai is the same one used elsewhere: draft → test → review → improve → repeat. Some mechanics change because Claude.ai doesn't have subagents, which the skill elsewhere spawns to run test cases in parallel. Without them, Claude runs the test cases itself, one at a time, and skips baseline runs, quantitative benchmarking and blind comparison. The iteration loop stays in place: Claude improves the skill, reruns the test cases and asks you for feedback.